**Catching a confirmation whose citation does not hold**

A verifier agent can mark a claim "confirmed" and quote a line that does not really back it up. The Claude Cookbook fact-check, built as a Claude Code dynamic workflow and launched from the Python Agent SDK, guards against this with a third stage whose agents are called skeptics:

```text
3. SKEPTIC: for every "confirmed" verdict, one skeptic agent re-reads the cited
source and tries to refute the confirmation. If the skeptic finds the citation
does not actually support the claim, the verdict changes to "contradicted".
```